Before sitting down to configure his team's new legal assistant, a product counsel asks which papers he should gather and what will be taken from them. The cold-start-interview skill in Anthropic's privacy-legal plugin, part of the claude-for-legal repository, names three seed documents: the privacy policy, supplied as a URL or a file; the team's data processing agreement (DPA) template; and one reference privacy impact assessment (PIA). The skill tells Claude to read all three. From the policy it extracts the commitments the company makes. From the DPA template it extracts the contract positions, noting any deltas versus the stated positions. From the reference PIA it extracts the structure. He therefore needs a link to or copy of the policy, the template, and a single finished assessment.